Whether readable Transcripts and Safety Cases go to the customer's own bucket is a choice in one Enterprise Frontier Safeguards (EFS) beta environment, while the encrypted Sealed Safety Data has to go to that bucket regardless. The environment with this split is Claude Platform. By contrast, EFS on Claude Platform on AWS and on Claude Models on Google Cloud (Anthropic managed) requires the bucket for Transcripts and Safety Cases too.